**Paid Claude API contracts: editing the billing address**

Paid Claude API contracts allow the customer to update the billing address directly. The setting is in the Claude Console under Settings > Billing > Billing Addresses. This differs from self-serve API accounts in usage tiers 1-4, where the address is tied to the payment method and changes by updating that payment method. The billing address determines how taxes are calculated on Claude purchases.